The startup check for Claude Code's Bash sandbox can fail, such as when bubblewrap, a program the sandbox uses on Linux and WSL2, isn't installed. By default, a failed check doesn't stop Claude Code. Claude's commands run unsandboxed instead, without the limits on where they write and which hosts they reach. Setting `sandbox.failIfUnavailable` to `true` in `~/.claude/settings.json` makes Claude Code refuse to start in that case.